Email alerts are how risk detection in self-hosted Claude Managed Agents notifies you. A message goes out when a daily check finds new high-risk sessions or pauses an agent. Setting up email is a best practice for the feature, and it takes one piece of configuration: connect a mail server to your self-hosted server once, so that alerts can be sent.